**List Academy Enrollments (Claude API)**

List Academy Enrollments is the Claude API endpoint at `GET https://api.anthropic.com/v1/organizations/academy/enrollments`. It returns the Academy Enrollments of an organization's members, and each enrollment shows one member's progress in one Claude Academy course. The accepted credential is an Admin API key with the `read:academy` scope. Only Claude Enterprise organizations can use the endpoint. It is not available to Claude Platform (Claude Console) organizations, and it is not available to organizations that have HIPAA readiness enabled.